A request for a sales forecast from GoHighLevel data comes down to which deals may close within a period and what amount they may bring. Deal values, dates and chances held in the CRM, the customer relationship management system, supply the inputs, and the result is set against what was won. The Sales Pipeline for GoHighLevel plugin for Claude assigns this job to its `forecast-sales` skill.